Keeping earlier reasoning usable after a handoff between Claude models depends mostly on what the router leaves alone. It must not filter `thinking` blocks out of the history when the model changes; a block the new model cannot read is dropped by the API, not rejected. It must also send the same `system` prompt and `tools` list whenever the receiving model validates the other model's blocks against the preceding conversation. That validation is the prefix check of preserved thinking.